**`max_tokens: 2048` compared with 1024 for the advisor tool**

`max_tokens: 2048` is the recommended starting cap for the advisor tool (`advisor_20260301`, Claude Messages API beta), where an executor model consults a stronger advisor. Anthropic tested it on a hard reasoning benchmark, n = 40 per configuration:

| `max_tokens` | Mean advisor output tokens | Calls truncated |
| --- | --- | --- |
| unset | ~4,200 to 5,900 | n/a |
| 2048 | ~630 to 840 | ~0% |
| 1024 | ~370 to 480 | ~10% |

That is roughly 7x less output at 2048, with no detectable quality loss, and roughly 10x less at 1024. Accuracy differences were within noise, so validate on your workload.